A voice engineer at a telecom company has been sending phone numbers to Zoom through its peering interface. She is drafting a design note and needs to list the permissions that Zoom names for those numbers.

Three classic OAuth scopes apply, according to the classic scopes reference in the Zoom plugin's oauth skill (`partner-built/zoom-plugin` in `anthropics/knowledge-work-plugins`). Each concerns E164 numbers, meaning numbers in the E164 format, sent via the peering API:

```
phone_peering:master
phone_peering:read:admin
phone_peering:write:admin
```

The `phone_peering:read:admin` scope is for viewing those numbers, and `phone_peering:write:admin` is for viewing and managing them. The `phone_peering:master` scope is for viewing and managing the numbers of subaccounts. Her note can therefore sort each feature by whether it views numbers, changes them or reaches subaccounts.